Leila, a platform engineer, notices that Claude Code remembers a correction from last week. She searches her project's instruction file for it and finds nothing, and she wants to know where it was stored.

The correction came from auto-memory, the Claude Code feature that automatically saves preferences, corrections, and patterns between sessions. It writes memories to its own location:

```
~/.claude/projects/<project>/memory/
```

There is one such directory per git repo root, so each of Leila's repositories has its own. These memories are separate from the two `CLAUDE.md` files, which she maintains by hand:

- `~/.claude/CLAUDE.md`, the user-level file
- `./CLAUDE.md`, the project-level file

That separation explains her empty search. To see what was saved automatically, she looks in the `memory/` directory for that repo, not in either `CLAUDE.md`.